**Admin API key or `org:admin` token: accepted ways to read usage**

An Admin API key can call the Usage and Cost Analytics API, and so can an OAuth access token that has the `org:admin` scope; both are Admin API credentials. A Linked billing app's operator service account is the wrong choice, because by default its federation rule grants `workspace:developer`, not `org:admin`. Leave that account's scope alone as well: `org:admin` covers the whole Admin API, so don't add it there. Linked billing is part of Claude Platform OAuth, a Beta Service whose endpoints, parameters, and behavior can change.